**What if I give `/goal` a condition that can't be done? Won't Claude Code loop until I notice and kill it?**

There is a verdict for that case. After each turn, an evaluator model checks your completion condition against the conversation, and one of its possible answers is "impossible", meaning it has judged that the condition can never be satisfied.

When that verdict comes back, Claude Code clears the goal and adds a failed entry to the transcript together with the evaluator's reason. You don't have to run `/goal clear` afterward, since the goal is already removed. If you also want a bound on how long a goal runs, put a turn or time clause in the condition, for example `or stop after 20 turns`.